**What stays in memory until the cache TTL expires**

KV cache representations and cryptographic hashes are what Anthropic keeps, in memory, while a Claude cache entry lasts. Once the cache time to live (TTL) runs out, both are promptly deleted, and the prompts and outputs themselves are not stored. That is the retention behavior of prompt caching on `/v1/messages`, which is marked "Yes" for HIPAA readiness and "Yes" for zero data retention, covering Legacy ZDR and Enterprise Frontier Safeguards ZDR (beta).